**How do I get the employment-legal plugin to write a shorter version of an investigation for someone who won't read the whole memo?**

That is Mode 5 of the internal-investigation skill, part of the employment-legal plugin in Anthropic's claude-for-legal GitHub repository. Mode 5 drafts audience summaries of an internal investigation. You can start it with the slash command:

```
/employment-legal:investigation-summary
```

A plain request in the form "draft a summary for [audience]" triggers it as well. The skill instructs Claude to ask who the audience is and what decision or action the summary is meant to support, so have both answers ready. As with every output of this plugin, the result is a draft for attorney review and not a legal conclusion.